**Where does an MCP request state its protocol version?**

*I'm used to agreeing on a Model Context Protocol version once in a handshake. How does a server on `2026-07-28` know which version I'm speaking?*

In Model Context Protocol (MCP) version `2026-07-28`, each request says so itself. Every request declares its version with the `io.modelcontextprotocol/protocolVersion` key in its `_meta` field:

```json
{
  "_meta": {
    "io.modelcontextprotocol/protocolVersion": "2026-07-28"
  }
}
```

The server accepts or rejects each request independently, so the key belongs on every request you send, and not only the first. The handshake you remember comes from revisions `2025-11-25` and earlier. When you use the Streamable HTTP transport, the same value also travels in the `MCP-Protocol-Version` header.